**Can I attach tab state to every tool result, errors included?**

No. In the Claude API's browser use tool (`browser_toolset_20260801`), the `browser_state` block, which reports your open tabs, has three placement rules:

- It goes only on results that answer a call to a browser member tool such as `navigate` or `left_click`. A result for one of your custom tools doesn't get one.
- Each `tool_result` carries it at most once.
- It never appears on a result with `is_error: true`.

When you have no tab state to report, leave the block out. An empty `tabs` list is not the way to say that, since `tabs` is the full inventory of open tabs; omission is how "no tab state to report" is expressed.